**One threshold in my litigation-legal setup is wrong. Do I really have to sit through the whole interview again?**

No. The cold-start-interview skill of the litigation-legal plugin, in Anthropic's claude-for-legal repository, gives lighter ways to adjust the practice profile that setup wrote. You can state the change in plain words, such as "update my playbook to prefer X" or "change my escalation threshold to Y", and the relevant skill will write the change. To be re-interviewed on a single part of the profile, name that part after the redo flag:

```
/cold-start-interview --redo <section>
```

That command re-interviews only the named part. Editing the config file directly is also an option.